Growth at a surveying firm means another hire, and the engineer who maintains its field-note formatter expects an instant $100 USD more to spend on the Claude API. The firm's Claude Team plan has four Premium seats and three Standard seats, and the new hire gets a Premium seat.

Two rules change her estimate. First, seats added to a Team plan count toward the pooled API credit starting with the next billing month's credit, because each credit is based on the seats on the plan at the start of that billing month. Second, the pool stays capped at $500 USD.

At $100 USD per Premium seat and $20 USD per Standard seat, this month's pool remains $460 USD. Next month the seats add up to $560 USD, so the linked Claude Console organization receives the capped amount, $500 USD.